A placeholder that was copied during installation and never changed can block an upgrade of self-hosted Claude Managed Agents from 0.17.0 or earlier. Because the value is public knowledge, it offers no secrecy, and release 0.20.0 won't start with it in place. Check what your deployment uses as its server API key, and swap in a new one if you find the sample, `<pick-a-strong-server-api-key>`.